# "Make it cheaper" with no memory of the trip

A travel planner built in Rust sends each traveler message to Claude as a brand-new request. When someone types "make it cheaper" after receiving an itinerary, the request contains no itinerary to revise.

The fix in the Anthropic Rust SDK (beta) is to grow the same parameters turn by turn. Pass `&params`, a reference, to `create()` so the value remains usable. Then call `add_message()` twice, once with Claude's reply and once with the traveler's next turn, and send again:

```rust
let reply = client.messages().create(&params).await?;
let params = params
    .add_message(reply)
    .add_message(MessageParam::user("Make it cheaper."));
let reply = client.messages().create(&params).await?;
```

The reply goes into `add_message()` exactly as it came back. The second request to the Claude API now holds the first question, the itinerary and the follow-up, in that order.